An HVAC company's troubleshooting assistant, built on Claude, sends the same long equipment manual excerpt in every test conversation. The developer expects the HTML eval report to balloon with hundreds of copies and sketches a preprocessing script to swap the excerpt for a short tag.

The hillclimb report already does this in the data it embeds in `report.html`. Strings of at least 1 KB that repeat across transcripts are stored once in a map named `strtab`:

```ts
strtab?: { [key]: string }
```

Each occurrence is replaced by the reference `"\u0001S:<key>"`, and `hc-adapt.js` resolves those references at load. The manual excerpt qualifies because it is both long enough and repeated, while strings under 1 KB fall outside the rule.

`strtab` exists only in the `report.html` embed and is never written to `state.json`, so a script that reads `state.json` will not find that map there.